**How many API keys does the Claude Cookbook RAG guide need?**

Running the Claude Cookbook guide "Retrieval augmented generation" (July 2, 2024) takes keys from two providers. Anthropic supplies access to Claude, and Voyage AI supplies the embeddings used for retrieval, so an Anthropic key alone is not enough. During setup, the Python code puts each key into the process environment, naming them `ANTHROPIC_API_KEY` and `VOYAGE_API_KEY`.

```python
import os
os.environ["ANTHROPIC_API_KEY"] = "ANTHROPIC KEY HERE"
os.environ["VOYAGE_API_KEY"] = "VOYAGE KEY HERE"
```

The strings on the right-hand side only mark where your actual Anthropic and Voyage AI keys belong.